Choosing how to use Model Context Protocol (MCP) with the Claude API depends on where the server runs and what is needed from it. A local stdio server, an MCP prompt, an MCP resource, or closer control of the connection calls for managing the MCP client yourself and converting types with the Anthropic SDK's client-side MCP helpers. If the server is remote with a URL and tool support is the sole requirement, set the beta MCP connector's `mcp_servers` API parameter instead.